**Steering toward one tool with a sentence**

One added sentence can direct Claude toward a particular tool: `What's the weather like in London? Use the get_weather tool in your response.` This is a request and not a guarantee, because Claude may answer directly. The application therefore confirms the call by looking for a `tool_use` block, the content block that represents a tool call. The approach suits models that reject forced calls, such as Claude Fable 5.2. In the Messages API, the sentence goes in a `user` message while `tool_choice` stays at `auto`.